The UI Toolkit, one of two Zoom Video SDK UI styles alongside Custom UI, draws three common asks according to the Zoom plugin's reference "Forum-Derived Top Questions (Video SDK)": retrieving errors and logs, capturing images or snapshots, and detecting screen sharing. The reference's answer pattern has two parts. First, confirm the UI Toolkit version and the SDK version. Second, clarify which surfaces the Toolkit abstracts and what requires the underlying SDK APIs.